Debate students spar with a practice partner built on Claude, trading arguments for many rounds. Its developer fears that storing the transcript for reuse means paying to rewrite the whole thing after each rebuttal.

Automatic prompt caching in the Messages API writes only what is new. With `"cache_control": { "type": "ephemeral" }` at the top level, every request caches up to its last cacheable block and reads earlier content from cache. A first request ending at User(2) writes everything. The next, ending at User(3), reads System through User(2) and writes Asst(2) and User(3). The one ending at User(4) reads System through User(3) and writes just Asst(3) and User(4).

The breakpoint, where the cached prefix ends, advances by itself, so no markers are edited between rounds. The default lifetime is 5 minutes, refreshed on each use. Amazon Bedrock (`bedrock-runtime`) lacks automatic caching.